A wealth advisor at a small firm spends Monday mornings copying figures out of a client database, a portfolio system and email before any real work begins. She wants an assistant that already knows the routine jobs of her profession and reads from the software her firm has now.

Claude for Financial Advisors, a plugin listed on the Claude marketplace at claude.com, is built for this. It supplies ready-to-run workflows for financial advisors inside Claude Cowork. The workflows draw live data from the tools the firm already uses, reached through third-party connectors, which are the links between Claude and outside software. She adds the plugin with the "Add to Claude" button on its listing. It is for financial professional use only and is not investment, legal, or tax advice.